**Making Claude Desktop restart when nobody clicks Relaunch to update**

People can leave **Relaunch to update** unclicked in the Claude Desktop sidebar, and the app stays on its earlier version although IT has installed a newer one. By default, the app doesn't restart itself in that situation. An administrator of a third-party (3P) deployment who has stopped automatic updates with `disableAutoUpdates` can change that with one more key: `installedUpdateEnforcementEnabled`, set to `true`. For Windows devices the restart applies to `.msix` installs, and devices need a version that supports the key before they receive it.